At an architecture firm, one developer has already put a custom skill for project proposals into the organization's library. A colleague building a new proposal-drafting agent has been retyping similar guidance into the system prompt and wonders whether she can reuse the existing work.

She can, through the Skills field of the Claude Console agent builder. The builder is the beta visual interface for configuring Claude Managed Agents, and Skills is one of the agent definition fields it walks through, alongside model and system prompt, MCP servers, and tools. Two kinds of skill can be attached to an agent there: Anthropic skills, and custom skills from the organization's library. She attaches her colleague's proposal skill to the new agent, and if an Anthropic skill also suits the job, she attaches it in the same field.